`resource_arn` is a read-only string on the `anthropic_beta_bedrock_memory_store` resource in the Anthropic Terraform provider. It gives the ARN of the Amazon Bedrock memory store itself, which is a named container for agent memories, and it is not the ARN of an IAM role. The value never changes. For a store that was created without an ARN, the attribute is null.